**A breakpoint on the last block of `messages` in a thread**

A `cache_control` breakpoint on the last block of a request's `messages` writes the prompt cache on that request. This holds on message threads, the Claude API beta (`message-threads-2026-08-12`) that stores a conversation so later requests send only new messages. Because the write belongs to the request that carries the breakpoint, caching each new turn takes a breakpoint on every request. If a request has none, it might still read part of the conversation from the cache.